**I've been reading about the live dashboards in Claude for Manufacturing. My understanding is that they're separate pages in my Claude account and don't touch the BI dashboard we already have. Have I got that right?**

Yes. In the Claude for Manufacturing plugin, the live dashboards defined in `live-dashboard.md` are the plugin's own pages, and they live in the user's Claude account. They exist for Operations and Quality: each is published to the user's Claude artifact store on the first run and updated in place at the same URL on every later run.

When a plant also has a dashboard in SharePoint or a BI tool, the plugin's live dashboards sit beside it and never write into it. An update to the Operations or Quality dashboard in Claude therefore leaves your BI page as it was.